While building an internal dashboard for a game studio, Mei needs to decide what shape of data her code should expect when it looks up one job from the studio's self-hosted agent setup. She has been treating the response as an anonymous blob of JSON and wants to know what it actually represents.

The Claude API's Get Work Item endpoint, `GET /v1/environments/{environment_id}/work/{work_id}`, returns a `BetaSelfHostedWork` object. That object is the work resource: it represents one unit of work in a self-hosted environment. In the example response its `type` field is `"work"`, and it carries an `id` and an `environment_id`.

Mei can name her dashboard's data model after `BetaSelfHostedWork`. The endpoint is in beta; example requests send `anthropic-beta: managed-agents-2026-04-01` and a Claude API key, since the environment key is rejected.